**Q: I've been treating the Managed Agents session update like a patch: send only the MCP server I'm adding and let the API append it. A colleague says that's dangerous. Who's right?**

Your colleague. In Claude Managed Agents (beta), a `tools` or `mcp_servers` array in a session update has full-replacement semantics. Nothing is merged: the array you provide becomes the new value. If the session had three MCP servers and you send an array holding only the fourth, the session ends up with one.

Use a read-modify-write sequence instead:

1. `GET` the session.
2. Edit the array, adding or changing the entry while keeping the rest.
3. `POST` the complete array back.

The update is accepted only when the session is `idle` and has no open workflow run.